Credentials for MCP servers call for planning ahead in the Claude Managed Agents beta. The list of MCP servers on an `idle` session can be replaced later, but the vaults that serve as MCP credential references cannot be attached after the fact. They have to be supplied when the session is created. Passing them in an update fails with "Not yet supported", even though the SDK exposes the parameter. The create-only field in question is `vault_ids`.